**I started a Claude Code Remote Control session in the wrong project. I can just switch it to the right folder from the client I'm connected with, can't I?**

Not since Claude Code 2.1.321. That release changed Remote Control sessions to keep the folder they were started in, and a connected client can no longer move a session to another folder. A session launched in the wrong project therefore stays in that project's folder, whatever the client asks for. The folder that counts is the one where the session began.